**Hang on, my Claude Managed Agents coordinator handed work to an agent I never created. Is that a bug?**

If the agent uses the `multiagent_20261001` type, that is default behavior. In Claude Managed Agents (beta), this type has `subagents` enabled by default, and the `inline_agents` setting inside `subagents` is enabled as well. With `inline_agents` on, the agent can delegate to agents it defines itself, so delegation isn't limited to workers you set up ahead of time.

You didn't have to opt in for this to happen. If you'd rather the coordinator not define its own helpers, set `subagents.inline_agents` to `{"type": "disabled"}`, which keeps your roster in place. When workflows are on, do the same under `workflows` and list the workers in `workflows.predefined_agents`.